**Q: Am I remembering correctly that close to nine in ten Cyera employees use Claude every week?**

Yes. Anthropic's case study on the cybersecurity company Cyera reports 88% weekly active usage of Claude Enterprise across roughly 1,500 employees, and it says that usage includes the newest hires. Steve Klementowski, Cyera's VP of AI, gave an example involving a recent starter and an RFP (request for proposal): "We had someone three weeks into the job respond to a 60-page RFP using Claude to give it an initial pass." The figure measures weekly activity and covers the company as a whole, where R&D works in Claude Code and other staff work in Claude Cowork.